The known-limitations reference in the Zoom plugin, a partner-built Claude plugin hosted in Anthropic's knowledge-work-plugins repository, records two limitations for Zoom on Linux. Headless operation, meaning running without a display, requires the X virtual framebuffer (Xvfb) for some features. The reference also notes that UI customization on Linux is limited compared to other platforms.